A newcomer to the team behind a board-game café's website is reading the code that labels guest remarks. Each request carries the remark and a description of the JSON that should come back, and she asks the senior developer which of these things stay on Anthropic's side after the call.

The feature in use is structured outputs, which makes Claude's response follow a JSON schema sent with the request. For zero data retention (ZDR), its eligibility is "qualified", and the qualification concerns the schema. Prompts are not stored, and Claude's outputs are not stored, so neither the guest's remark nor its label is kept. The JSON schema is the only thing cached, and it stays cached for up to 24 hours since its last use. One further caveat belongs in the senior developer's answer: restrictions apply to Covered Models.